**We have dozens of groups like `eng-payments` and `eng-search`. Does self-hosted Claude Managed Agents take a regex, or must I list each one?**

Use a wildcard pattern. In the `roles` list of an `auth.issuers` entry, a `group` value matches either exactly or as a pattern where `*` stands for any run of characters and `?` for one character.

```yaml
roles:
  - group: "eng-*"
    role: developer
  - group: "support-tier?"
    role: user
  - group: eng-leads
    role: admin
```

The available roles are `admin`, `developer`, and `user`, and the highest match wins. A member of `eng-leads` matches two rules here and becomes `admin`.

The server reads a caller's groups from the token claim named in `groups_claim`, which defaults to `groups`. A name starting with `/` is treated as a JSON Pointer into nested claims.